**Where Windows administrators should put Claude Code managed settings**

An administrator who deploys managed settings for Claude Code on Windows should check which folder holds the file. On January 9, 2026, version 2.1.2 deprecated the location under `ProgramData`, which was `C:\ProgramData\ClaudeCode\managed-settings.json`, and asked administrators to migrate away from it. The path they were directed to sits under `Program Files`:

```
C:\Program Files\ClaudeCode\managed-settings.json
```